Henrik runs Claude Code overnight to migrate hundreds of configuration files. When the service is overloaded, he would prefer that Claude Code be allowed to wait several minutes between attempts, but the highest value he could set used to amount to about a minute.

The control is the environment variable `CLAUDE_CODE_OVERLOADED_RETRY_MAX_DELAY_MS`, which, as its name says, is the maximum delay in milliseconds for retries after an overload. Claude Code 2.1.323 (November 12, 2026) changed the variable's maximum from 64000 to 300000, that is, from 64 seconds to five minutes.

On that version Henrik can go up to the new ceiling before launching his overnight run:

```bash
export CLAUDE_CODE_OVERLOADED_RETRY_MAX_DELAY_MS=300000
claude
```

The change concerned the largest value that the variable allows, so 300000 is the top of the range.